**Our nightly job posts each plugin's current `served_version_id` back to the Claude Enterprise Plugins API as a sanity step. Since nothing changes, it's harmless?**

It has effects. On an unpinned plugin, sending the already served version to `POST /v1/organizations/plugins/{plugin_id}` pins it: `served_version_pinned` becomes `true`, later uploads stop being served automatically, and the pin cannot be undone in the API or in claude.ai. That is the right request when you want to freeze a plugin, but not as a routine check.

On a plugin that is already pinned with no version waiting, the request changes no field, records no event and does not check the version's content scan. It still sets the pin through the API, which no field shows. To merely verify state, use `GET /v1/organizations/plugins/{plugin_id}`.